**`output_config.effort` as the only variable in a sweep**

In a Claude API effort sweep, `output_config.effort` is the single field allowed to vary. A sweep replays sample requests at several effort settings to compare cost and quality, and each setting forms one cell of the comparison. The cells must be byte-identical apart from that field, and one model is used for all of them. Holding everything else fixed is part of what keeps the comparison honest.